**We'd like to host the agent's sandbox ourselves. Does that rule out Claude Managed Agents?**

*I figured "managed" meant Anthropic's infrastructure only.*

It doesn't rule it out. Claude Managed Agents, Anthropic's prebuilt agent harness, offers two sandbox options: a Linux container hosted by Anthropic, or a self-hosted sandbox. You can take the self-hosted option and still build on Claude Managed Agents. The Messages API, the other way to build on Claude Platform, works differently: there you bring your own sandbox. In short, Messages API developers supply the sandbox themselves, while Claude Managed Agents users choose between Anthropic's hosted Linux container and one they host.